**Methods of a custom `SessionStore` adapter**

`SessionStore` is the Claude Agent SDK interface for mirroring session transcripts to your own backend. A custom adapter must implement `append`, which writes transcript entries, and `load`, which reads them back. Four further methods are optional, and each makes one capability work against the store:

| TypeScript method | Python method | Enables |
| :- | :- | :- |
| `listSessions` | `list_sessions` | `listSessions()` |
| `listSessionSummaries` | `list_session_summaries` | one-call metadata reads |
| `delete` | `delete` | `deleteSession()` |
| `listSubkeys` | `list_subkeys` | subagent resume |